**Six programs, one line to change in each**

Following along on a laptop is the reason each file in this Code with Claude workshop from Anthropic has a single line to change and rerun. There are six files, all short Python programs using the plain Messages API. One covers the memory tool with context editing, and the others cover effort, the advisor tool, tool search, programmatic tool calling, and code execution with the Files API. The set is titled "Building Blocks" and lives in `building-blocks/` of `anthropics/cwc-workshops`.